A museum's guide assistant has two consumers: a kiosk screen that visitors watch, and a nightly report job that reads what happened during the day. The developer currently has both asking the server for news on a timer. In Claude Managed Agents (beta), activity in a session is exchanged as events, through three endpoints:

- `GET /v1/sessions/{session_id}/events` (ListEvents) lists events by polling and is paginated.
- `POST /v1/sessions/{session_id}/events` (SendEvents) sends events, such as a user message or a tool result.
- `GET /v1/sessions/{session_id}/events/stream` (StreamEvents) streams events via SSE (server-sent events).

The kiosk sends visitor questions with SendEvents and switches from its timer to StreamEvents. The report job keeps ListEvents and follows the pages. In Python the methods are `client.beta.sessions.events.list`, `send` and `stream`; Go names the last one `StreamEvents`. Raw HTTP needs `anthropic-beta: managed-agents-2026-04-01`.